A volunteer programmer at a community library wants an agent that finds duplicate records in catalog exports and merges them. She has never built an agent before and has spent a week comparing server rentals, assuming she needs a machine for its scripts.

She doesn't need one. Claude Managed Agents, which is in beta, offers a cloud environment as its default, and that is the recommended starting point for anyone who is new to the product or unsure where tools should run. Anthropic runs an isolated container for each session, with common languages and tools installed, so she hosts nothing. The "Get started with Claude Managed Agents" quickstart uses a cloud environment too.

The alternative is a self-hosted sandbox, where tools run on your own machines. It is the right choice only if tools must run on infrastructure you control, and her catalog scripts have no such requirement.